An AWS administrator at a furniture retailer gets a ticket asking for "whatever details Anthropic needs about our S3 bucket." She wants an exact list before replying.

The colleague will use Create External Storage in the Claude API (`POST /v1/organizations/external_storage`, in beta, with `efs-2026-10-01` in the `anthropic-beta` header), which registers a bucket that Anthropic writes inference data to. For Amazon S3, the `provider_config` object in the body takes four values: `type` set to `"aws"`, `account_id` (the 12-digit ID of the AWS account that owns the bucket), `bucket_name`, and `region` (the bucket's AWS region).

```json
{
  "provider_config": {
    "type": "aws",
    "account_id": "111122223333",
    "bucket_name": "oakline-claude-data",
    "region": "us-east-1"
  }
}
```

If the retailer has several AWS accounts, the ID to send is the bucket owner's. The region deserves a check as well, because activating the storage fails if Anthropic can't use buckets in that region.